**My job runs every 20 minutes. Is automatic caching useless for it?**

*It sends the same long prefix to Claude Sonnet 5.6 each run. I heard that entries vanish after a few minutes.*

With the default setting, the entry would expire between runs, because automatic caching uses a 5-minute TTL (time to live). The top-level field can ask for one hour instead:

```json
{ "cache_control": { "type": "ephemeral", "ttl": "1h" } }
```

The longer lifetime raises the write price. Cache writes with a 1-hour TTL cost 2 times the base input token price, against 1.25 times for 5-minute writes. On Claude Sonnet 5.6, whose base input price is $2 / MTok, that means $4 / MTok instead of $2.50 / MTok.